**Q: We're on seat-based Claude Enterprise. I expected to prepay for usage credits like I did at my last company on a Team plan. What's the setup here?**

Prepayment is the Team plan model. On a seat-based Enterprise plan, usage credits, which let members keep working after reaching their seat's included limit, are billed at the end of each month based on actual usage.

To set them up, log in to your seat-based Enterprise organization as an Owner or Primary Owner and click "Enable" in Usage credits. You'll then be prompted to set monthly spend limits, and you can apply them to the organization as a whole, to a seat tier, or to individual members.